**`GET /events` and `POST` in the `webhook.ts` channel example**

`GET /events` and `POST` are the two directions of the HTTP handler in `webhook.ts`, an example Claude Code channel written in TypeScript that listens on port 8788. `GET /events` holds an SSE stream open so that curl can watch outbound messages live. `POST` carries inbound traffic and is gated on the `X-Sender` header, which must be in the allowlist. The local walkthrough trusts only the value `dev`, whereas a real bridge would check the platform's user ID. Channels are MCP servers that push events into a session; they're in research preview, and Team and Enterprise organizations must enable them.

```bash
curl -N localhost:8788/events
curl -d "list the files in this directory" -H "X-Sender: dev" localhost:8788
```